A QA lead has a Claude Code hook, a script that fires at a set event, which prints her full test report. On large runs the report is tens of thousands of characters, and she notices that only its beginning appears, next to a file path.

That behavior dates from Claude Code 2.1.89. Hook output over 10,000 characters is no longer injected directly into context, the material the model works from. It is saved to disk, and a file path plus a 2,000-character preview takes its place.

She has two ways to work with this. She can trim the report so that it does not exceed 10,000 characters, the threshold for the change. Or she can leave it long, knowing that the full output is in the file at the given path and that only 2,000 characters appear as the preview.